After adding prompt caching to a Claude API request in Rust, a developer can check whether the cache was used by looking at the token usage on the reply. The `anthropic` crate (Rust SDK, beta) gives the number of input tokens served from the cache in the `cache_read_input_tokens` field under `message.usage`.

```rust
use anthropic::types::messages::{CacheControl, TextBlockParam};

let system = TextBlockParam::new(long_system_prompt).cache_control(CacheControl::ephemeral());
let message = client.messages().create(params.system([system])).await?;
println!("{:?}", message.usage.cache_read_input_tokens);
```